**Avoiding abstract frameworks for a tech workforce program**

Frameworks built on abstract concepts are the risk when Claude is told only that the subject is a generic "training program." To get a tech workforce toolkit that reflects how the program will really run, give Claude realistic outcome targets, the wraparound services on offer and the commitments employer partners have made. Then spell out the actual program model, such as 20 weeks of virtual instruction combined with paid corporate internships and industry certifications.